The `ant` CLI is Anthropic's command-line tool, used for signing in and for running CLI examples with Claude Managed Agents (beta). On macOS, Linux or Windows Subsystem for Linux (WSL), this curl command installs it:

```bash
curl -fsSL https://platform.claude.com/install/ant.sh | sh
```

On macOS, Homebrew is a second option:

```bash
brew install anthropics/tap/ant
```